The computer toolset is how a Claude API request asks for computer use (desktop control) today. It is generally available, so no beta header accompanies it, and its `tools` entry consists of the type alone:

```python
tools=[{"type": "computer_toolset_20260801"}]
```

There is no `name` on this entry. The `display_width_px` and `display_height_px` fields belong to the earlier `computer_20251124` tool and are not part of the toolset. An optional `configs` map can be added to turn member tools off.